**Finding a skill, command or agent that did not load**

When a skill, command or agent from a project or plugin fails to load in Claude Code, one possible cause is size. Since version 2.1.340, released on December 8, 2026, these items have been skipped when the frontmatter, the block that opens their file, exceeds 64 KB. To learn which file went over, run the command that names it:

```
/status
```